Certificate errors in an MCP tunnel on Claude Platform (research preview) appear as `tls handshake failed` in the proxy logs and come with a three-item checklist. Verify that the signing CA (certificate authority) is registered with Anthropic for that tunnel. Verify that the certificate's Subject Alternative Name matches `*.<tunnel-domain>`. Verify that the server certificate has not expired. These are the checks to run when Anthropic rejects the proxy's certificate during inner TLS.